**Q: What is "Ship Your First Managed Agent", and where does it live?**

Ship Your First Managed Agent is a workshop sample from Anthropic. It sits in the `ship-your-first-managed-agent/` directory of the GitHub repository anthropics/cwc-workshops, which collects materials from the Code with Claude workshops that Anthropic runs. The sample has participants bring an on-call agent online using Claude Managed Agents. Both the repository and the sample carry the same warning: they are not maintained and are not accepting contributions. To get a copy:

```bash
git clone https://github.com/anthropics/cwc-workshops
cd cwc-workshops/ship-your-first-managed-agent
```